**Pre-checking Slack IDs on the client before a Claude Tag call**

Lowercase letters, punctuation or spaces after the first character disqualify a Slack-issued ID, and so does a length of 33 characters or more. The opening letter must be right as well: `T` or `E` for a workspace, `C` or `G` for a channel, which rules out the `slws_` and `slch_` IDs that the API itself issues. When such a value is sent in a query parameter or under `slack` in a request body, the beta Claude Tag API for Claude Enterprise organizations responds with `400`.